A graduate student is discussing a long research paper with Claude and keeps wondering whether the two of them are looking at the same page. He wants the document visible right where the conversation is happening.

The Nutrient PDF Editor plugin, found in the Claude marketplace, addresses this. According to its marketplace listing, the plugin renders the Nutrient Web Viewer, its PDF viewer, inside the Claude conversation. The listing gives the purpose plainly: the user and Claude "share the same view" of the PDF. For the student, the paper appears within the chat, and what he sees is the view Claude has as well.

He adds the plugin with the "Add to Claude" button on its marketplace page. Among its tools are open_document, get_view_state and set_view_state.